The federation environment variables tell the Anthropic SDK or the `ant` CLI which `org:admin` Workload Identity Federation rule, organization, service account and identity token to use:

```bash
export ANTHROPIC_FEDERATION_RULE_ID=fdrl_...
export ANTHROPIC_ORGANIZATION_ID=00000000-0000-0000-0000-000000000000
export ANTHROPIC_SERVICE_ACCOUNT_ID=svac_...
export ANTHROPIC_IDENTITY_TOKEN_FILE=/path/to/jwt
unset ANTHROPIC_API_KEY ANTHROPIC_AUTH_TOKEN
```

`ANTHROPIC_IDENTITY_TOKEN` is the alternative to `ANTHROPIC_IDENTITY_TOKEN_FILE`. The final line matters because `ANTHROPIC_API_KEY` and `ANTHROPIC_AUTH_TOKEN` each take precedence over federation on Claude Platform.